**Q: How do I switch ultracode on and off in the middle of a Claude Code session?**

Use the `/effort` command. Ultracode is the Claude Code setting under which Claude orchestrates dynamic workflows for substantive tasks. The first command below turns it on for the current session, and the second turns it off:

```text
/effort ultracode
/effort ultracode off
```

If you prefer the slider, open it with `/effort`, press `Tab` to flip the **Ultracode** toggle, and then press `Enter` to apply the change. Both the `off` form and the slider toggle require Claude Code v2.1.284 or later. Ultracode is unavailable when workflows are turned off or the model doesn't support `xhigh` effort.